Between 20 and 50 developers is the pilot size that Anthropic suggests for the first stage of bringing Claude Code into an organization. The selection criterion is existing comfort with AI-assisted tools. Of these pilot members, Anthropic writes: "These aren't just your early adopters—they're your future agentic coding champions." The recommendation appears under the heading "Start with power users" in the guide "Scaling agentic coding across your organization."